Priya, a technical lead at a logistics firm, is scoping an integration and needs to tell her team how many calls they must wrap to manage the individual entries kept inside a memory store on Amazon Bedrock. The Memories (Amazon Bedrock) beta API reference on the Claude platform docs gives her the count: five. They are Create a Memory, List Memories, Retrieve a Memory, Update a Memory and Delete a Memory.

One shared prefix keeps her wrapper small, because every path begins with:

```
/anthropic/v1/memory_stores/{memory_store_id}/memories
```

Here `{memory_store_id}` stands for the ID of the store that holds the memories. Creating and listing use that path as it stands. Retrieving, updating and deleting add `/{memory_id}`, the ID of one memory, to the end. Priya plans five methods built on a single base path.